Authorization server metadata discovery in the Model Context Protocol (MCP) is the step where a client fetches the document describing an authorization server from a well-known endpoint. The 2026-07-28 MCP specification says clients MUST attempt multiple well-known endpoints during this step. Doing so handles different issuer URL formats and ensures interoperability with two specifications, OAuth 2.0 Authorization Server Metadata and OpenID Connect Discovery 1.0. The approach is based on RFC 8414 Section 3.1 and RFC 8414 Section 5.